**The `credentials` skill: uploads and guided setup**

The `credentials` skill in the OneSignal plugin for Claude Code handles some items by upload and others by guidance. It uploads an Apple APNs .p8 key, a Firebase Cloud Messaging (FCM) service-account JSON, or a web Site URL to OneSignal. For Safari certificates, email SPF/DKIM/DMARC DNS records and SMS sender registration, it gives the user guided setup.